A cleanup that looks only for API keys can miss sandbox code that will still break. Calls that the Claude API restricts may also fail when the code authenticates with something other than an API key, such as a Claude API access token. For that reason, the steps for moving calls out of a Claude Managed Agents (beta) `limited` cloud sandbox should be applied to access tokens and other Claude credentials as well as to keys.